**Is there any way to be told when a customer's Enterprise Frontier Safeguards approval changes? Polling all day feels wasteful.**

Subscribe a webhook endpoint to the `user_profile.program_status_updated` event on Claude Platform. It signals that a customer's Enterprise Frontier Safeguards (EFS) status might have changed. Anthropic sends it in cases such as these:

* It approves a customer or withdraws approval.
* A feature that the approval covers becomes `inactive`.
* You have ended EFS for a customer.

Those are examples, not a complete list. Take the word "might" seriously too: the event prompts you to reread `programs.efs` on the user profile. Some changes send no event, so keep a scheduled check alongside the webhook.